A data analyst at an insurance broker knows that the claims team's Claude plugin has been released around sixty times, yet her request for its history brings back only twenty entries.

Twenty is the default page size of List Plugin Versions in the Claude Plugins API. The optional `limit` query parameter sets how many items come back per page. It defaults to `20` and accepts values from `1` to `1000`. Asking for 100 per page covers her case in one call:

```bash
curl "https://api.anthropic.com/v1/organizations/plugins/$PLUGIN_ID/versions?limit=100" \
    -H 'anthropic-version: 2026-10-21' \
    -H "Authorization: Bearer $ANTHROPIC_API_KEY"
```

For a longer history she passes the response's `next_page` token as `page` in the following request. The endpoint is open to Claude Enterprise organizations only, not to Claude Platform (Claude Console) organizations or organizations with HIPAA readiness enabled.